**Glossary: four terms, organized by what the attacker uses**

These definitions follow Anthropic's guide "Zero Trust for AI Agents." Each term names a different thing that an AI agent reads or stores and that an attacker can turn against it.

**Prompt injection (inputs).** An external attacker inserts malicious instructions that make the agent follow the attacker's commands. Direct injection comes through user input, and indirect injection comes through external sources.

**Tool poisoning (tool interfaces).** Attackers compromise interfaces such as MCP tool descriptors, schemas or metadata. The agent then invokes a tool on the basis of falsified capabilities, which leads to unintended actions. Commands hidden in a malicious tool's metadata can exfiltrate data without the user knowing.

**RAG poisoning (vector databases).** Malicious data is introduced into a vector database by way of poisoned sources, direct uploads or over-trusted pipelines. The contaminated context is retrieved when the agent answers queries, and the agent gives false answers or executes targeted payloads.

**Memory-based privilege retention (cached secrets).** This condition arises when agents cache credentials or keys for context reuse without proper memory segmentation. An attacker can prompt such an agent to carry out actions that the attacker's own credentials would never permit. The agent draws on secrets cached in a prior secure session to execute the request, and privileges are escalated across session boundaries.

In the first three entries, the attacker plants malicious instructions or data. In the fourth, the attacker makes use of secrets that the agent retained from an earlier session.